**Audit-log entries from strangers' `@claude` comments**

Cloud sign-ins in your audit log and Actions minutes spent on comments from people without write access can appear when a public repository runs Claude Code GitHub Actions through a cloud provider. The cause is step order. Any user's `@claude` comment starts the workflow, which generates a GitHub App token and signs in to Amazon Bedrock, Google Cloud's Agent Platform or Microsoft Foundry first. Only then does the Claude Code GitHub Action look at the commenter's write access and turn the request down. The fix is your own write-access verification step, placed ahead of the credential steps.